A `terminology` check in the clinical-note-extract skill, part of Anthropic's anthropics/healthcare repository, turns extracted values into codes during validation. The skill dedupes `(check.via, value)` pairs across all records, looks each pair up through whatever connector answers to `via`, and attaches `{code, code_status, display}`. When no connector exists for that `via`, the field gets `code_status: "unvalidated"` and is named in the report.